**Why hold cases back? If the pass rate on my whole eval rises after each fix, the app got better, didn't it?**

Not necessarily. When you hill-climb a Claude-powered app against a fixed eval, an analyzer reads transcripts each round and proposes changes. By design, it fixes the specific cases it sees. A score computed on those same cases can therefore rise through overfitting to them. Splitting the prompt set guards against this: the number you report must come from cases the analyzer never read. In the default split, the analyzer reads the train set's transcripts, while the test set is scored every round and never opened by it. The test score is the headline result.